Sofia's data team is split: some use Claude Code in the terminal, some in the Desktop app, and some in VS Code. She wants her mod's pane to show a test-coverage chart to all of them, and she needs to know what can draw where.

The graphic elements that a `ui.render` hook gets from `$.ui.resolve(e)` each cover only some surfaces:

| Element | Draws | Works in |
| :- | :- | :- |
| `Shader` | A backdrop drawn on the GPU over an `Svg` | Desktop |
| `Svg` | An SVG document | Desktop, VS Code |
| `Raster` | A grid of colored cells | Terminal |
| `Image` | A picture | Terminal, Desktop |

In the Desktop app, `Image` requires Claude Code v2.1.337 or later in the Code tab.

None of the four covers all three places. Sofia can check `e.surface` in the hook, then return a `Raster` in the terminal and an `Svg` in the other two.